SSE is a deprecated transport of MCP (the Model Context Protocol), yet Claude Managed Agents (beta) has not cut off servers that depend on it. When a server supports SSE and no other transport, an automatic fallback keeps it working. The transport that a server should support for use with Managed Agents is MCP's streamable HTTP transport.